**Counting how many people actually wrote in**

The owner of a small bakery asks how many real inquiries came by email this month, so she can decide how much time to set aside for replies. The Gmail inbox traps guide in Anthropic's Small Business plugin tells a skill to filter in two passes before counting anything as inbound human mail. The first pass removes storefront and processor senders. The second removes bulk and transactional senders, with patterns like these:

```
no-reply
noreply
notifications@
store+
learn@
ads-
```

The guide lists these "and the like", so they are examples rather than a complete set. If nothing survives both passes, the honest answer is zero, and the skill should report it plainly. A raw thread count is never to be presented as inquiry volume, because an inbox is mostly machine mail.